**`client.beta.messages.stream` with `fallbacks` (Anthropic Python SDK)**

`client.beta.messages.stream` accepts `betas` and `fallbacks` arguments, which enable server-side fallback on a streamed request. This beta feature of the Claude API and Claude Platform on AWS moves classifier-blocked Claude Fable 5 turns to Claude Opus 4.8.

```python
from anthropic import Anthropic

client = Anthropic()
messages = [{"role": "user", "content": "Hello, world"}]
with client.beta.messages.stream(
    model="claude-fable-5",
    max_tokens=1024,
    messages=messages,
    betas=["server-side-fallback-2026-06-01"],
    fallbacks=[{"model": "claude-opus-4-8"}],
) as stream:
    final = stream.get_final_message()
```

A switch inside the stream shows up as a `content_block_start` event whose `content_block.type` is `"fallback"`. That event is not always emitted, so `usage.iterations` on the final message remains the definitive per-turn check.